**Saved our EFS buckets. Are they ready right away?**

*The data controls update returned, so can we go on to enrolling our Google Cloud project?*

Not yet. After a platform saves storage settings for Enterprise Frontier Safeguards (EFS, in beta) on Claude models on Google Cloud, Anthropic checks every bucket and key. Expect roughly half an hour in the usual case. Read the settings back with the Python SDK:

```python
project_number = "123456789012"

client = anthropic.Anthropic()

controls = client.beta.organization.providers.google.projects.data_controls.retrieve(
    project_number
)

print(controls)
```

Here `project_number` is the project that calls Claude. Repeat the call until each bucket and key shows the status `active`. When a check fails, the response names the problem: correct it, then save the settings again with `data_controls.update`.